**Q: What does the wire format for listing an MCP server's skills look like?**

SEP-2640, the MCP Skills Extension proposal created on 2026-04-23, uses a JSON-RPC method named `skills/list`. The request looks like this:

```json
{
  "jsonrpc": "2.0",
  "id": 4,
  "method": "skills/list",
  "params": {}
}
```

The `result` in the proposal's example response has this shape, with the entries abbreviated:

```
{"resultType": "complete", "skills": [...]}
```

`skills` is required and is an array of skill entries. Each entry describes one skill, a directory of agent instructions with a `SKILL.md`, through its `uri`, `frontmatter` and `resources` fields. The request also accepts an optional pagination cursor. Because SEP-2640 is Final and preserved as a historical record, later protocol changes appear only in the current MCP specification.